The connect token of an MCP tunnel in Claude Enterprise is the credential that the tunnel client, a part of the tunnel stack you run, reads when it starts. Soon after that token expires, the tunnel client disconnects. Replacing a connect token follows a fixed order: every install of the tunnel moves to a new token first, and only afterward does an Owner revoke the old token.